Tomasz's service makes many routine calls through the Anthropic SDK, and his tracing backend is filling up with spans that nobody reads. He wants to keep some kinds of request and drop others, deciding at the start of each span instead of cleaning up afterwards.

An OpenTelemetry sampler, the component that decides which spans are kept, can make that choice for the SDK's `anthropic.<resources>.<method>` spans, such as `anthropic.models.list` or `anthropic.files.upload`. The Anthropic SDK sets two attributes when it starts such a span: `http.request.method` and `http.route`. Because they are present from the start, a sampler can use them.

Tomasz writes his sampling rule against those two attributes. He uses `http.request.method` to distinguish requests by HTTP method and `http.route` to distinguish them by route, then keeps the combinations that his team investigates.